The founder of a three-person startup hopes to assign features to an AI tool overnight and ship whatever appears by morning, unread. Anthropic's January 21, 2026 article "Eight trends defining how software gets built in 2026" points to a different working model. From studying how developers actually work with AI, Anthropic concluded that the shift to agentic coding, in which AI agents write the code, relies on active collaboration. AI serves as a constant collaborator, the article said, but using it effectively requires supervision, validation and human judgment. Anthropic supported this with research from its Societal Impacts team, in which developers reported being able to "fully delegate" only 0-20% of tasks. For the founder, that means someone still supervises the agent, validates its output and makes the judgment calls.